# Questions about reply ratings in Claude Desktop on 3P

**What are the rating buttons?**
In Claude Desktop on third-party (3P), version 20.3155.0 or later, users can rate a reply in the Claude tab with **Good response** or **Bad response**.

**Who receives a rating?**
Your own OpenTelemetry collector does, through the app's telemetry export. Ratings aren't sent to Anthropic.

**What is in the record?**
Every rating is exported as a `custom3p_reply_rated` record. It contains the rating itself, the reason that the user picked, and the comment that the user typed, and it leaves out the conversation. The typed comment can arrive even when content capture, the `otlpContentCapture` key, is off.

**A user saw an error after rating a reply. What does it suggest?**
Check the collector. If it refuses requests or can't be reached, the rating fails and the user who sent it sees an error. That is the only case in which the app shows such a failure. Otherwise Claude Desktop continues to work, drops the affected telemetry batches, and shows nothing.

**How do I remove the buttons?**
On Claude Desktop 20.10192.0 or later, set `rateChatsEnabled` to `false`. Update the devices before you deploy the key, because an earlier version doesn't recognize it.

**Is there a way that works on older versions?**
Setting `otlpDesktopLogLevel` to `off` removes the buttons in any version. It has a broader effect than `rateChatsEnabled`: it also stops all of the desktop application's own events from being exported.